**Where `task_budget.remaining` is rejected**

`output_config.task_budget.remaining`, the `remaining` value of a task budget in the Claude Messages API, returns a 400 error on two kinds of request once on-demand compaction (beta `compact-2026-09-04`, select models) is involved.

| Request | Sending `remaining` |
| --- | --- |
| Sets the `compaction` parameter to ask for a summary | 400 error |
| Carries the returned `compaction` block in `messages` | 400 error |

Because the block opens `messages` on the turns after a summary, the value has to stay out of those requests as well as the summary request.